**Bug retrospective: a Go worker that executed every custom tool call from Claude Managed Agents**

*Background.* A custom tool is one that the application runs itself. The agent requests it with an `agent.custom_tool_use` event, and the application replies with a result. In this example, a Go worker using the beta `client.Beta` API offered a tool that restarts a staging service.

*Defect.* The worker ran the tool as soon as the event appeared and never read the event's `evaluated_permission`. That value must be examined before anything else. An `ask` requires confirmation before the tool runs. A `deny` means that the tool is not run and that no result is sent.

*Investigation.* The team printed the session's events with the self-paginating iterator to find the calls involved:

```go
iter := client.Beta.Sessions.Events.ListAutoPaging(ctx, session.ID, anthropic.BetaSessionEventListParams{})
for iter.Next() {
    event := iter.Current()
    fmt.Printf("%s: %s\n", event.Type, event.ID)
}
if err := iter.Err(); err != nil {
    panic(err)
}
```

*Fix.* The permission check now precedes execution, and only calls that were permitted to run reach the reply step. The reply is itself an event, sent with the session ID:

```go
_, err = client.Beta.Sessions.Events.Send(ctx, session.ID, anthropic.BetaSessionEventSendParams{
    Events: []anthropic.BetaManagedAgentsEventParamsUnion{{
        OfUserCustomToolResult: &anthropic.BetaManagedAgentsUserCustomToolResultEventParams{
            CustomToolUseID: toolUseEventID,
            Content: []anthropic.BetaManagedAgentsUserCustomToolResultEventParamsContentUnion{{
                OfText: &anthropic.BetaManagedAgentsTextBlockParam{Text: "Service restarted."},
            }},
        },
    }},
})
if err != nil {
    panic(err)
}
```

Here `toolUseEventID` is the worker's variable for the ID of the `agent.custom_tool_use` event being answered, a value such as `"sevt_abc123"`. The text travels in the `OfText` variant of a `Content` entry.